**Replies stay long after effort is lowered**

A developer notices that replies became longer than with prior Opus models, lowers effort, and finds that the visible text is still long. This matches the behavior of Claude Opus 5. Longer user-facing responses are its default, and the effort parameter acts on the amount of thinking, so it is an unreliable way to trim what the user reads. An explicit prompt instruction about length is the control to use on Claude Opus 5.